**Q: Two paths, two roots: the Claude API skill's report script lives in one place and my eval results in another. How do I invoke it without breaking one of them?**

Spell out the skill's base directory and don't `cd` into it. Builder paths are relative to that base directory, which is shown when the skill loads, while the flow directory `.claude/hillclimb/<flow>/` is relative to your project.

```bash
R="<base directory>/shared/evals/report"
B="$R/build-report.mjs"; [ -f "$B" ] || B="$R/build-report-lite.mjs"
node "$B" .claude/hillclimb/<flow>/
```

The second line selects the full builder when it is present in the skill directory and falls back to the lite one. Use `bun` in place of `node` if that is the runtime on your PATH.